Five minutes of silence ends a Claude API stream in the Anthropic TypeScript SDK: once a stream has started, that long a gap with no data makes it fail under default settings. You can pick another duration in milliseconds or drop the SDK's limit entirely with `null`, for all of a client's requests or for just one. The setting that controls this idle period is `streamIdleTimeout`.